**We run two kinds of ads, creator-style vertical clips and a calmer brand film. How do QuickDesign's `tiktok` and `minimal` caption presets differ?**

They match your two formats closely. In `quickdesign video subtitle`, the QuickDesign CLI command that burns captions into a video, the `tiktok` preset uses bold white Montserrat at size 100 with a purple highlight. It places captions at the bottom and shows 1 word per line, and it is meant for UGC (user-generated content) creator videos and vertical reels.

The `minimal` preset is quieter. It uses normal-weight white Inter at size 60, has no highlight, fits 8 words per line and turns animation off. The quickdesign skill in anthropics/claude-plugins-community lists it for editorial, brand and professional ads. Pass `--style tiktok` or `--style minimal` to choose.